An agency hosts PHP storefronts for several furniture makers in one application, and each maker has supplied its own key for Claude. The code looks up the right one at runtime, so a single value in the server's environment cannot cover everyone.

This is the case for the `apiKey` named argument of the Anthropic PHP SDK's client:

```php
use Anthropic\Client;

$client = new Client(apiKey: $makerKey);
```

Passing `apiKey` is intended only for times when a specific key must be injected. The default remains `new Client()` with no arguments, which resolves credentials from `ANTHROPIC_API_KEY`, `ANTHROPIC_AUTH_TOKEN` or an `ant auth login` profile, and that default is the better choice for local development. The agency keeps the key in a variable filled at runtime rather than hardcoding it, then makes its Claude Managed Agents calls through `$client->beta`.